Six to 10 minutes is the time in which Anthropic says most reviews complete, compared with about 20 minutes in the research preview period. The company rounds that improvement to about 3x faster. These figures belong to Code Review, the feature enabled in Claude Code settings, and Anthropic gave them when announcing its general availability to Claude Team and Enterprise organizations.